**`inline-tools-2026-09-15`: defining tools mid-conversation**

The beta header `inline-tools-2026-09-15` lets a Claude API request define a tool inside a `tool_addition` block of a system message. Use it for a tool learned of after the conversation began, or for one whose schema changes. On a platform without this header, a newly learned tool takes another route. Add it to the end of `tools` with `defer_loading: true`, which the preserved-thinking prefix check doesn't treat as a change, then offer it by name using the beta header `mid-conversation-tool-changes-2026-07-01`.